Lena asked Claude to attach a remote tool server to her account during a session. Claude ran `claude mcp add --web`, which printed a link and exited at once, and she suspects a failure.

This is one of two normal early exits in Claude Code. When Claude runs the command for you, when its input or output is piped, or when you are in a cloud session, it prints the link and what to click, then ends. Lena finishes on claude.ai, then loads the tools with `/reload-plugins` or a new session.

In the other case the command says `already connected` or `needs no sign-in from you`. No browser opens, and loading the tools is the only step left.

The command adds an MCP server as a claude.ai connector. It needs a claude.ai login and v2.1.330 or later (Pro, Max, Ultra) or v2.1.332 or later (Team, Enterprise).